**Why do my `callTool` and `approvedByUser` functions get a third argument in Anthropic's Managed Agents TypeScript reference loop? Can I ignore it?**

Don't ignore it. It's an `AbortSignal`, and both functions should stop when it aborts. For each step (prompting or running), the Claude Managed Agents loop creates an `AbortController` keyed `${step.name} ${call.id}`. The signal reaches `approvedByUser(call.name, call.input, signal)`, `callTool(call.name, call.input, signal)`, `events.send` and the sleep between send retries.

```typescript
const task = new AbortController();
tasks.set(key, task);
start(task.signal).catch((error) => {
  if (task.signal.aborted) return;
  console.error(error);
  process.exit(1);
});
```

A task is aborted once its step is no longer needed, and all tasks are aborted when the loop ends. Errors from aborted tasks are ignored, while an error from any other task exits the process.